A Claude API error response body has three top-level fields. `type` is set to `"error"`, `error` is an object holding its own `type` and a `message`, and `request_id` identifies the request. This example is a 400 response for a missing required parameter:

```json
{
  "type": "error",
  "error": {
    "type": "invalid_request_error",
    "message": "max_tokens: Field required"
  },
  "request_id": "req_011CSHoEeqs5C35K2UUqR7Fy"
}
```